# Creating the S3 bucket and KMS key for Enterprise Frontier Safeguards on Amazon Bedrock

Enterprise Frontier Safeguards (EFS) keeps retained prompts and responses in storage that the customer controls. A platform, meaning a company that serves Claude to its own customers ("end customers") through Amazon Bedrock, arranges an S3 bucket and a KMS key for each end customer who is eligible for EFS. Either the platform or the end customer can hold them. The holder creates them by following AWS's bucket and key instructions, with four settings.

**Region.** Each EFS end customer is isolated in their own Bedrock project. The bucket and key belong in the Region where that project will be created.

**Account.** A platform that holds the bucket places it in the AWS account that makes the requests. If the bucket sits in any other account, the platform's transcripts can leave out its system prompt and tool definitions.

**Policies.** The bucket policy and the key policy both set `aws:SourceAccount`. Its value is the platform's AWS account ID, not the end customer's, whichever party holds the bucket.

**Notifications.** The holder of the bucket and key also reviews Safety Cases. S3 event notifications for `review-cases/` and `review-notices/` make sure that no Safety Case goes unnoticed.

Two configurations must be left off the bucket. One is an Object Lock default retention. The other is a bucket policy that denies uploads without an encryption header. AWS accepts a bucket with either setting, so acceptance does not show that the bucket works: deliveries to such a bucket fail.